Omar, a junior accountant, posts a question about month-end reconciliation in a Slack channel and realizes he forgot to tag Claude. He edits the message, adds `@Claude` at the front, saves it, and waits. Nothing happens.

Claude Tag doesn't respond to an edit. Editing a message to add the mention is one of the cases that produce silence even though the message now includes `@Claude`. Omar should delete the message and send a new one with the mention included from the start:

```text
@Claude can you explain how to reconcile these two ledger totals?
```

When a new message @-mentions Claude in a channel, Claude reacts to it with an emoji within a few seconds to show that it picked the message up. It then answers in a thread under the message, or starts a working session there for a longer task.